**Form mode and URL mode in MCP elicitation**

Form mode and URL mode are the two ways an MCP server can request input through elicitation, the feature that lets a server ask a Claude Code user for input mid-task. In form mode, Claude Code shows a dialog with fields defined by the server, such as a project name and a due date, which the user fills in and submits. In URL mode, Claude Code asks whether to open a link in the browser. Servers use URL mode for a flow that finishes outside the terminal, such as sign-in.